**Who can use Delete bundle in Claude Tag**

**Delete bundle**, the Claude Tag action that revokes a bundle's credentials everywhere they applied, is available to an Owner of the Claude organization or to a Claude Tag admin. A Claude Tag admin is someone to whom an Owner has delegated the **Claude Tag Admin** permission on the Enterprise plan. There is one exception to the shared access: only an Owner can delete a bundle that a channel rule names.